**Equitable estoppel and waiver templates (claim-chart skill)**

Equitable estoppel, as worded in the claim-chart skill's element templates in Anthropic's claude-for-legal repository, has four baseline elements: "Defendant's conduct or representation," "Plaintiff's reliance on it," "Detrimental change in plaintiff's position," and "Injustice if estoppel is not applied." The waiver entry is shorter, with two elements: the existence of a known right, and voluntary relinquishment of that right, which must be intentional and made with knowledge. Both sit among the library's affirmative defenses and are baselines to be confirmed against the jurisdiction's law.